**Q: A teammate wrote `disable-model-invocation: Yes` in a Claude Code skill. Is that a bug? I thought it had to be `true`.**

It is valid. Boolean fields in the YAML frontmatter of a Claude Code `SKILL.md` accept more than `true` and `false`. They also take `yes`, `no`, `on`, `off`, `1` and `0`, in any letter case, so `Yes` and `ON` are accepted too.

```yaml
---
name: deploy
description: Deploy the application to production
disable-model-invocation: Yes
---
```

That flexibility applies to the value. The field name is strict: it must match the documented spelling exactly, hyphens included, or Claude Code ignores the field without reporting an error.